# Design review: changing the prompt cache duration in the middle of a conversation

**Proposal under review.** A service on the Claude API Messages API caches each conversation at 5 minutes. When a user goes idle, it resends the current prompt with the 1-hour cache duration to preserve the entry. When the user is active again, it returns to 5 minutes.

The comments rely on Anthropic's tests of October 21, 2026, on Claude Fable 5.1, Claude Opus 5.5, Claude Sonnet 5.5 and Claude Haiku 5.5, run with no tools, adaptive thinking and `high` effort.

**Comment 1: the resend does not preserve anything for an hour.** A 1-hour request with no new content read the existing 5-minute entries but left them without the longer lifetime. When the identical request was repeated 8 minutes afterward, it found nothing to read (12 of 12).

**Comment 2: adding a turn makes the switch, at a one-time cost.** The first 1-hour request with a new turn got no cache read and wrote the entire prompt at the 1-hour price (55 of 55). The following 1-hour request read all of it (36 of 36). With a prompt of just over 100,000 tokens, the costs were:

| Model | Switching request | Turn that reads the cache |
| --- | --- | --- |
| Claude Fable 5.1 | $2.01 USD | $0.026 USD |
| Claude Opus 5.5 | $0.80 USD | $0.020 USD |
| Claude Sonnet 5.5 | $0.40 USD | $0.010 USD |
| Claude Haiku 5.5 (long context prices) | $0.10 USD | $0.005 USD |

**Comment 3: the return trip is harmless.** In a conversation cached at 1 hour, a 5-minute request read the full prefix and wrote just the turn it added (12 of 12).

**Suggested change.** Remove the resend. Consider caching the system prompt at 1 hour from the first request, since a system prompt cached that way was still read after the switch (12 of 12).